Two leaders at a software company disagree about introducing an AI programming assistant. One wants to switch it on for everybody on Monday, and the other wants a long trial before anyone else gets access. A program manager has to propose a path.

Anthropic's article "How to scale agentic coding across your engineering organization" recommends neither extreme. It says effective rollouts balance speed with learning, and that successful organizations build expertise incrementally while maintaining momentum rather than deploying to everyone at once or creating lengthy pilot phases. It lays out three steps:

1. **Start with super users:** a pilot group of 20-50 developers who already use AI-assisted tools.
2. **Launch with a hackathon:** a kickoff event where pilot users share techniques and prompts while everyone experiments together.
3. **Scale through internal expertise:** the pilot group transitions to an advisory role as more people use the tools.